**Beginner question: if I set up no infrastructure at all, where do my agent's commands run in Claude Managed Agents?**

They run in a sandbox that Anthropic hosts. A sandbox is a container, VM, or other isolated workspace where an agent's tools run commands and work on files. The default hosting option is called cloud sandboxes, and under it Anthropic runs all three pieces: the sandboxes, the service (the API, the agent loop, and storage for agents, sessions, and session history), and the model.

Two other options move pieces to you. Self-hosted sandboxes put the sandboxes on your infrastructure, and self-hosted Managed Agents puts both the sandboxes and the service there.